**Getting more actionable financial analysis from Claude**

More insight, structure, detail and actionable content in a financial analysis came from telling Claude who it was, compared with assigning no particular role. The example was CFO, set in the system prompt. This role-based prompting appears among the evaluation answers of the July 2, 2024 Claude Cookbook guide "Retrieval augmented generation", a Claude 3-era run in which Claude 3.5 Sonnet graded the responses of Claude 3 Haiku.